# Briefing for Clinic IT and Ethics Reviewers: Integrations in Claude for Law School Clinics

**Subject.** The `legal-clinic` plugin (Claude for Law School Clinics) from Anthropic's claude-for-legal repository, and what it connects to.

**Included.** The plugin ships with two general connectors, declared in its `.mcp.json` file. The Slack connector can search messages, read channels and find discussions. The Google Drive connector can search, read and fetch documents.

**Not included.** Some features refer to outside systems for document management, launch trackers, eDiscovery, case management and regulatory feeds. These integrations are not bundled. Where a clinic's environment already has an MCP server (the component that connects the plugin to such a system) for one of them, the relevant features will use it. Where there is none, the plugin falls back to file upload and manual workflows.

**Possible later.** The plugin's README lists Clio as an optional future integration and says that 120+ law schools use Clio for case management. The plugin starts with file upload. A Clio connector would let `/client-intake`, the structured intake command, and `/status`, the case summary command, pull case data directly.

**Left for the clinic to decide.** The README does not pick an account tier for client confidentiality. It treats Team vs. Enterprise as an open question for each clinic's IT and ethics review. On data handling, it states that the desktop architecture of Claude Cowork, one of the products in which the plugin can be installed, processes data locally.